Kwame writes inventory software for a warehouse. His new function works in every demo, yet he suspects trouble with an empty shipment, or with two pickers claiming the last item at the same moment.

Those worries fall under correctness, one of the four dimensions in the code-review skill of Anthropic's Engineering plugin (repository anthropics/knowledge-work-plugins). The correctness dimension covers edge cases (empty input, null, overflow), race conditions and concurrency issues, error handling and propagation, off-by-one errors, and type safety.

The empty shipment corresponds to the empty input edge case on that list, and the two pickers correspond to race conditions and concurrency. To have the function reviewed, Kwame gives its location to the skill's command:

```
/code-review <PR URL or file path>
```

The same review also looks at security, performance and maintainability.